A gym's booking assistant must never reserve a class that is already full, and every reservation should be logged. On the Claude Agent SDK, `PreToolUse` and `PostToolUse` hooks did this around the developer's own `book_class` function.

In Claude Managed Agents (beta), that function is a custom tool: it is declared on the agent and runs in the developer's process. The client already sees every `agent.custom_tool_use` event before responding, so the hook logic goes there. In Python, with the developer's own helpers `is_full`, `book_class` and `log`:

```python
case "agent.custom_tool_use":
    if is_full(event.input):
        result = "Class is full."
    else:
        result = book_class(**event.input)
        log(result)
    client.beta.sessions.events.send(
        session.id,
        events=[
            {
                "type": "user.custom_tool_result",
                "custom_tool_use_id": event.id,
                "content": [{"type": "text", "text": result}],
            }
        ],
    )
```

Built-in tools run in the sandbox and need `permission_policy: always_ask` for the client to review each call.